Safety Correspondence, one of three data categories for customer-owned storage in Enterprise Frontier Safeguards (EFS, in beta), is made up of Safety Cases, Safety Notices, and your Safety Case Responses. Prompts and responses are never part of it; those belong to Sealed Safety Data and Transcripts. Your team is the party that reviews the Safety Cases.